Freeing one of a session's 25 child-thread slots in Claude Managed Agents (beta) takes more than waiting for a subagent to finish its task. Going idle releases nothing, so a coordinator with 25 idle subagent threads is still at the maximum. Advisor threads and a workflow run's threads never take a slot, so leave them out of the count. What releases a slot is archiving the thread, either with `POST /v1/sessions/{sid}/threads/{tid}/archive` or with the Python SDK's `client.beta.sessions.threads.archive(thread_id, session_id=...)`.